**What an outcome-oriented session reveals, and what it keeps hidden**

In Claude Managed Agents, defining an outcome (beta, header `managed-agents-2026-04-01`) adds a grader to the session. The grader scores the agent's artifact against a rubric in a separate context window, and the client sees the two parties in different levels of detail.

The agent's messages and tool use arrive as `agent.*` events. The grader is represented on that stream by three span events that sessions without an outcome never emit. `span.outcome_evaluation_start` marks the beginning of an evaluation over one iteration loop, `span.outcome_evaluation_ongoing` is a heartbeat during it, and `span.outcome_evaluation_end` marks the end of the cycle. A heartbeat looks like this:

```json
{
  "type": "span.outcome_evaluation_ongoing",
  "id": "sevt_01ghi...",
  "outcome_id": "outc_01a...",
  "iteration": 0,
  "processed_at": "2026-03-25T14:02:10Z"
}
```

No field there conveys how the grader is reasoning, which remains opaque. What it concluded is written in the end event's `explanation`, for instance "All 12 criteria met: revenue projections use 5 years of historical data, ...".

A client with no stream listener can read status from the session resource instead. Polling `GET /v1/sessions/{session_id}` gives `outcome_evaluations`, an array whose entries each hold a `result`. The Python SDK form is:

```python
session = client.beta.sessions.retrieve(session.id)
for outcome in session.outcome_evaluations:
    print(f"{outcome.outcome_id}: {outcome.result}")
```

Only one outcome is supported at a time. The terminal end event of the current outcome is the cue to send another `user.define_outcome`. The session keeps the earlier outcome's history, and it can equally be continued as an ordinary conversation.